An appraisal tool for classic motorcycles has `claude-opus-5-6` search the web for auction results. Its developer wanted a ceiling on retries after interrupted searches, but declared the counter inside the `for` body, so it restarted at zero on every pass.

Those interruptions are `pause_turn` stops: a server-side tool reached its iteration limit, and re-sending the request resumes the turn. A manual tool loop in the Claude API's Go SDK bounds them with a counter declared outside the loop:

```go
pauses := 0
for {
    // call client.Messages.New, then append resp.ToParam() to messages
    if resp.StopReason == anthropic.StopReasonPauseTurn {
        pauses++
        if pauses > 5 {
            log.Fatal("turn still paused after 5 resumes")
        }
        continue
    }
    pauses = 0
    // handle the other stop reasons
}
```

Each paused response adds one, and the sixth consecutive pause aborts, so a turn gets at most 5 resumes in a row. Any response that is not paused sets the count back to 0.